The canva-creator skill of Anthropic's small-business plugin includes a brand-assets item in the pre-flight check it runs before Stage 1. When no storefront such as Shopify or Square is connected, the skill tells Claude to confirm one of two things with the owner: the path to product photos on disk, or that the brand kit is live in Canva.